No comparison means no verdict on whether a Claude Messages API request changed, even if the response reads zero tokens from the prompt cache. Code that pairs cache diagnostics results with `usage.cache_read_input_tokens` should skip such turns. Two values of `cache_miss_reason.type` identify them, `previous_message_not_found` and `unavailable`. This Python check, for a response whose `diagnostics` field is not `None`, detects both:

```python
reason = response.diagnostics.cache_miss_reason
no_comparison = reason is not None and reason.type in (
    "previous_message_not_found",
    "unavailable",
)
```